**Which paths should the MCP tunnel proxy config use for certificates: the ones on my host or the ones inside the container?**

Use container paths. In the Docker Compose install of MCP tunnels on Claude Platform (research preview), the `mcp-proxy` service mounts `./data` read-only at `/data` and mounts `./config/mcp-proxy.yaml` read-only at `/etc/mcp-gateway/config.yaml`. The reference config for programmatic access, written with a heredoc so the shell fills in `TUNNEL_DOMAIN`, looks like this:

```bash
cat > config/mcp-proxy.yaml <<EOF
listen_addr: ":8080"
log_level: info
shutdown_timeout: 30s
tunnel_domain: ${TUNNEL_DOMAIN}
tls:
  cert_file: /data/tls.crt
  key_file: /data/tls.key
routes:
  echo: http://hello-mcp:9000
EOF
```

The reference config for the manual flow, without programmatic access, is identical except that it omits `shutdown_timeout: 30s`. Swap the `echo` route, which targets the sample MCP server, for your own.